Employees at a retail chain keep asking Yolanda, their systems administrator, about a message that greets them in new chats and offers to resume older work. She plans to walk people through the migration in scheduled sessions and would like the message gone until then.

The message is the **Pick up where you left off** prompt in Claude Desktop on third-party (3P), the mode that uses the organization's own inference provider. A new chat or task shows it when Claude Desktop finds earlier Claude sessions on the computer that the user hasn't imported. Its **Start import** button opens **Settings > Import & export**, the page where **Import…** launches the **Import from Claude** wizard. Yolanda can hide the prompt by setting `bannerBehavior` to `off` under `claudeAiImport`, the same managed configuration setting whose `enabled` value turns the wizard on.